Over a long claude.ai conversation, a front-end developer named Aiko had Claude revise a pricing-page mockup six times. Her team now works in Claude Desktop on third-party (3P), with its own inference provider, and she wants the mockup there, including the third draft that she liked.

The claude.ai import brings the mockup, but only in its last state. For each artifact that Claude created in a conversation, and each file that Claude wrote with its file-creation tool, the import saves the final version as one of the imported conversation's output files. Earlier versions aren't kept, so the third draft won't arrive.

After importing, Aiko opens the conversation from the sidebar and finds the final mockup among its output files. She also checks for a notice: past a size limit, the rest of a conversation's artifact content isn't imported, and the conversation says so.